**Why some credentials should be replaced after the upgrade, not before**

Swapping in a new secret too early can expose the new one as well. In a self-hosted Claude Managed Agents deployment with the egress gateway, code running in a sandbox could read certain credential values, and those secrets stay valid until replaced. Finish upgrading all egress gateways, then issue the replacements. The affected ones are `environment_variable` credentials with `%25` anywhere in the value or `%2` at its end.